Geographic scope crossed with vertical focus, and customization crossed with scale, are two common ways to choose the axes of a 2x2 matrix, or four-quadrant grid, for industrial companies. Anthropic's anthropics/financial-services repository on GitHub lists both pairs under Industrial in the document named "Frameworks Reference", which sits in the references folder of the Market Researcher plugin's competitive-analysis skill.